`passWord` and `password` are two spellings of the meeting password parameter in the Zoom Meeting SDK for Web, and each belongs to a different view. Client View, which joins through `ZoomMtg.join()`, takes `passWord` with a capital W. Component View, which joins through `client.join()`, takes lowercase `password`. The Zoom plugin's troubleshooting guide in Anthropic's knowledge-work-plugins repository warns that mixing them up makes the join fail with a password error even when the password is correct.

```javascript
// Client View - capital W
ZoomMtg.join({
  passWord: 'meeting123',  // Capital W!
});

// Component View - lowercase
client.join({
  password: 'meeting123',  // lowercase!
});
```